A Mac fleet administrator, Andre, is entering Claude Desktop's Okta sign-in settings for the LLM gateway into his device management (MDM) tool. Out of habit he has made one row per value, starting with `inferenceGatewayOidc.clientId`.

Claude Desktop expects a different format. For gateway single sign-on, `inferenceGatewayOidc` is a single MDM key whose value is a JSON string, and it must not be split into separate dotted keys. In a macOS `.mobileconfig` payload for Okta, it sits beside the credential kind:

```xml
<key>inferenceCredentialKind</key>
<string>interactive</string>
<key>inferenceGatewayOidc</key>
<string>{"issuer":"https://YOUR_ORG.okta.com","clientId":"YOUR_CLIENT_ID","redirectPort":53180}</string>
```

The issuer, client ID and redirect port all go inside that one string. Andre can also avoid writing it by hand. If he fills in the fields in the in-app configuration window (**Developer > Configure Third-Party Inference…**), the in-app **Export** produces the correct format automatically.